**The redshift-api skill and raw HTTP**

The redshift-api skill belongs to the redshift plugin in Anthropic's claude-tag-plugins GitHub repository, a collection that connects the @claude agent to SaaS services. Its Amazon Redshift Data API reference has Claude send requests as raw HTTP. The AWS CLI command `aws redshift-data <action>` wraps the same request shapes with kebab-case flags, but that CLI is not available in the plugin's runtime. Request signing is left to the runtime, which replaces a placeholder header value with a real AWS request signature:

```
Authorization: placeholder    # the runtime replaces this with a real AWS request signature
```